A developer maintaining a throwaway test project had committed a line to the repository's settings so that Claude Code would skip permission prompts. After updating, the prompts were back, although the file was unchanged.

The setting was being ignored on purpose. Claude Code 2.1.257 (September 1, 2026) changed `defaultMode: "bypassPermissions"` to be ignored when it appears in `.claude/settings.json` or `.claude/settings.local.json`. The value `"auto"` was already treated that way in those two files.

Moving the line from one of those files to the other therefore does not help. The mode can still be chosen in three places:

- user settings
- managed settings
- the `--permission-mode` flag

For this one project, the developer passes the flag at launch:

```bash
claude --permission-mode bypassPermissions
```